`default_config.enabled: false`, with no individual tools enabled alongside it, is how the current format of Claude's MCP connector expresses a switched-off server. The connector is a beta Messages API feature for remote Model Context Protocol (MCP) servers. The setting goes in an MCPToolset inside the `tools` array:

```json
{
  "tools": [
    {
      "type": "mcp_toolset",
      "mcp_server_name": "example-mcp",
      "default_config": {"enabled": false}
    }
  ]
}
```

This replaces `tool_configuration.enabled: false`, which the deprecated `mcp-client-2025-04-04` version placed in the server's `mcp_servers` entry.